**I'm new to managing a Claude API organization. How can I see what rate limits apply to one particular workspace?**

Use the List Workspace Rate Limits endpoint, part of the Claude API's beta organization Workspaces endpoints. It is a `GET` request on the `rate_limits` path beneath the workspace, and it lists that workspace's rate limits:

```
GET /v1/organizations/workspaces/{workspace_id}/rate_limits
```

Replace `{workspace_id}` with the ID of the workspace you want to inspect. Changing the limits is handled by a different endpoint, Set Workspace Rate Limits, which takes a `POST` and adds a `{rate_limit_id}` to the path.